**Q: I pulled one of our Claude Managed Agents into Terraform with the `anthropic_beta_agent` data source, and one custom tool shows no permission policy at all. My guess is that nobody set one and the tool falls back to always being allowed. Did I get that right?**

Yes. In Anthropic's Terraform provider (`anthropics/anthropic`), the read-only attribute `tools.custom.permission_policy` holds the permission policy for a custom tool, and it can be absent when none was set. An absent policy means `always_allow`. A missing value should therefore be read as `always_allow` and not as `always_ask` or `auto`, the other two nested attributes that a custom tool's `permission_policy` offers.